A pipeline that sends many documents to the Claude API for review will meet some that cannot be reviewed, and paragraphs describing the obstacle add to output spend. The cheaper outcome is for Claude to signal the dead end with a short marker and halt there. To arrange that, choose a sentinel such as `<CANNOT_REVIEW>`, have the model emit it whenever it is unable to continue, and register the sentinel with the request. The mechanism that ends generation at the marker is a stop sequence.